Marisol runs a small event-planning business and keeps all her contracts, floor plans and budgets in cloud storage. She drafts client emails in Claude, but she loses time jumping to another window whenever she needs a file, a link or a place to put a finished draft.

The Dropbox plugin for Claude, listed in the Claude plugin marketplace, addresses this switching. It connects Claude to her Dropbox account, so she can find, inspect, organize, share and clean up content without leaving Claude. She can also save content that Claude generates and create sharing links from the same place. Its listing describes the purpose as searching, organizing, saving and sharing "without switching tools." Marisol adds it with the listing's "Add to Claude" button, signs in through Dropbox OAuth, and then asks for what she needs in plain language.